The file-only key `agent_identity.wag.authorization_servers` configures workload authorization grants on a self-hosted Claude Managed Agents server. Its value is a list of the OAuth authorization servers from which the server requests an access token for an agent. Because it has no environment variable, it goes in the YAML settings file. Grants also depend on the agent identity settings and on entries in `mcp.allowed_hostnames`. If the key is absent, the server accepts no new vault credential of type `wag`, and any call made under a `wag` credential that is already stored fails.